Two inexpensive workers, a shelf counter and a reorder drafter, used to do all the delegated work for a grocery chain's stock agent on Claude Managed Agents (beta). After a move from the `coordinator` type to `multiagent_20261001`, the agent began creating helpers nobody had listed.

Those are inline agents. `subagents.inline_agents` is on by default and lets the agent delegate to agents it defines itself, which run on the coordinator's model with all its tools. Disabling it keeps the agent to the listed ones, as before. With dynamic workflows on, the same setting is needed under `workflows`, along with a list in `workflows.predefined_agents`, since a workflow run doesn't use the roster. In Python:

```python
multiagent = {
    "type": "multiagent_20261001",
    "subagents": {"type": "enabled",
                  "predefined_agents": [counter.id, drafter.id],
                  "inline_agents": {"type": "disabled"}},
    "workflows": {"type": "enabled",
                  "predefined_agents": [counter.id, drafter.id],
                  "inline_agents": {"type": "disabled"}},
}
```

The whole block goes in one `agents.update()`.